To move an existing Node/TypeScript MCP server off the v1 package `@modelcontextprotocol/sdk` and onto SDK v2, the mcp-builder skill in Anthropic's anthropics/skills repository prescribes two steps: an automated rewrite, followed by fixing whatever the rewrite marks. The rewrite is started from the package root.

```bash
npx @modelcontextprotocol/codemod@latest v1-to-v2 .
```

The program doing the work is the official codemod, an automated code-rewriting tool published as `@modelcontextprotocol/codemod`, invoked here with the `v1-to-v2` argument. This procedure comes from the skill's Node/TypeScript MCP Server Implementation Guide (SDK v2).